"Quality Checks Before Finalizing" is the pre-submission checklist in the asset-comps writing style guide of Anthropic's anthropics/life-sciences repository. It has six items:

- every quantitative claim is cited to its specific source, not a homepage, inline or by reference number;
- every therapy in development has its stage and trial ID cited;
- all approval dates and timelines are cited;
- clinical endpoints and efficacy data link to trials or publications;
- URLs are specific and functional;
- conflicting sources are acknowledged and resolved.